**Q: Doesn't the contextual embeddings guide in the Claude Cookbooks only cover semantic search?**

No, it covers more than that. "Retrieval Augmented Generation with Contextual Embeddings" teaches how to use contextual embeddings with three things: semantic search, BM25 search, and reranking. The aim is to improve the performance of a retrieval-augmented generation (RAG) system. Contextual embeddings are made by adding relevant context to each document chunk before embedding it, which addresses chunks that lack sufficient context on their own. Semantic search matches on meaning, BM25 is a keyword-based ranking method, and reranking reorders retrieved results. The guide is one of the Capabilities guides in the GitHub repository anthropics/claude-cookbooks.